**Q: Where do the file upload types live in Anthropic's C# SDK? Which `using` do I add?**

Add `using Anthropic.Models.Files;`. That namespace gives you the Claude Files API types, such as `FileUploadParams` (what you send when uploading) and `FileMetadata` (what an upload returns). The methods themselves hang off the client as `client.Files`, for example `client.Files.Upload` and `client.Files.Download`. A typical upload file starts like this:

```csharp
using System.IO;
using Anthropic;
using Anthropic.Core;
using Anthropic.Models.Files;

AnthropicClient client = new();
```

The Files API is out of beta, so `client.Files` takes no beta header. It requires version 12.41.0 or later of the C# SDK.